Priya leads platform engineering at a logistics company. Her team builds agents through Anthropic's API, and she wants them to run inside a sandbox that the team hosts itself, with something in that sandbox governing what each agent may touch.

Anthropic's Claude changelog covered this on Sep 28, 2026, in an entry titled "Claude Managed Agents now works with NVIDIA OpenShell." It announced that NVIDIA OpenShell can serve as the runtime for self-hosted sandboxes in Claude Managed Agents, where it controls what an agent can access and do.

Two conditions matter for her planning. The entry is labeled Beta and describes the capability as a public beta, and the account type it lists is API. Since Priya's team already builds through the API, the announcement covers their kind of account, though she should treat the option as beta when scheduling work around it.